**Claude Sonnet 5.5 and repeated reminders**

Claude Sonnet 5.5 can read text that appears frequently after tool results as a prompt injection. This matters for the beta quiet-agent pattern on the Claude API, where an application appends a turn-scoped system message (an instruction lasting until the next user message) right after the tool results to ask for a progress update. Because reminders occupy that position, they need a cap. If the turn stays quiet, the application should stop after two or three of them.